The Task 2 (Financial Modeling) workflow of the initiating-coverage skill, in Anthropic's financial-services repository, uses the same time axis for its expense, income statement and cash flow templates. Each has nine annual columns. The first four, 2021A through 2024A, are actual years, and the next five, 2025E through 2029E, are estimated years. The income statement header shows the layout:

```
INCOME STATEMENT        2021A   2022A   2023A   2024A   2025E   2026E   2027E   2028E   2029E
```